**Suppose I pick two Legal Builder Hub settings that work against each other. Will the customize command say anything, or just save what I asked for?**

The `customize` skill in Anthropic's Legal Builder Hub plugin instructs Claude to flag the tension whenever a change would leave your profile internally inconsistent. It names two examples. One is having auto-update on while QA strictness is off, where QA strictness is the setting for how aggressively `/skills-qa` flags issues on a candidate skill before install. The other is a practice profile, the list of practice areas used to recommend community skills, that doesn't match any installed plugin. In cases like these, the skill calls for Claude to raise the mismatch with you.